`response_format="markdown"` is the human-readable output format for MCP tools described in the best practices reference of Anthropic's mcp-builder skill (anthropics/skills repository), and it is typically the default. Output in this format uses headers, lists and formatting for clarity. Timestamps are converted to a human-readable form, display names are shown with their IDs in parentheses, and verbose metadata is omitted.

```
response_format="markdown"
```